At the online clothing shop where Tomas keeps the books, sales figures count only after returns are subtracted. He worries that he will have to explain this every time he opens a new chat, and that forgetting once will produce a different total.

The Millentic connector's listing in the Claude marketplace addresses this. It says that, when working through the connector, Claude remembers business rules that the user teaches it. The example it gives is "what counts as revenue," which is the very definition Tomas cares about.

The stated purpose is that answers stay consistent across conversations. The rule has to come from the user: Tomas teaches Claude his shop's definition of revenue, and according to Millentic's listing, Claude remembers it in later conversations that use the connector.